**Remove Federation Rule Workspace (Claude API, beta)**

Remove Federation Rule Workspace is a beta organization endpoint of the Claude API. It disables a workload identity federation (WIF) rule for one workspace. The method is DELETE, and the path names both the rule and the workspace:

```
DELETE /v1/organizations/federation_rules/{federation_rule_id}/workspaces/{workspace_id}
```

Each call acts on the single rule and workspace pair given in the path. The caller needs an OAuth access token with the `org:admin` scope, because Admin API keys are not accepted.